The security center in Claude Enterprise, released in beta on November 5, 2026, carries an explicit limit from Anthropic: it "is guidance, not a certification or a guarantee of compliance with any law or standard." The page compares an organization's Claude security settings with Anthropic's configuration best practices and can be downloaded as a report for auditors, and it remains guidance in those uses.